A bucket can stop working under the Enterprise Frontier Safeguards beta while its status looks the same and its last-checked time hasn't moved. This can happen to customer-owned storage when Anthropic's daily check is inconclusive, since such a check updates neither value. There is also one status that a failed check doesn't alter. A bucket that no workspace uses now, but one did before, keeps that label, which is **Draining**.